**Pools and executors inside an Anthropic Java SDK client**

A client for the Claude API in Java is more than a bundle of settings. It holds a connection pool and thread pools, and several of the SDK's rules concern when those resources may be shared.

Sharing is intended between a client and its variants. Calling `withOptions()` on any client or service produces a temporarily modified configuration on top of the same connection and thread pools, and the original client or service is unaffected:

```java
AnthropicClient clientWithOptions = client.withOptions(optionsBuilder -> {
    optionsBuilder.baseUrl("https://example.com");
    optionsBuilder.maxRetries(42);
});
```

Two executors matter for asynchronous work. The completion executor starts async requests and processes their responses, while the `streamHandlerExecutor` runs the handlers of async streams. By default the completion executor grows to 64 threads at most. If every one of them is busy, as can happen when callbacks block, new work falls to the submitting thread. The thread that made the call, or a thread belonging to the HTTP client, can be blocked as a result.

An application may supply its own completion executor through `completionExecutor`, available in the latest version of the Java SDK, and two kinds of sharing then become harmful. The first is between the two roles: one bounded executor should not be passed to both `completionExecutor` and `streamHandlerExecutor`. An async stream occupies a handler thread for its whole duration, so a handful of streams could exhaust the pool and hold up every other async call. The second is with outside code: an `ExecutorService` supplied as the completion executor is shut down when the client closes, so neither other clients nor the rest of the application should use it.